After importing her export on a new Linux workstation, Sofia, a data engineer, notices that her coding sessions are missing. The import's last screen showed a list titled **Folders with Code sessions not imported yet**.

Claude Desktop on third-party (3P) expects a preparation step from people who use the **Code** tab. Before importing, the user copies the folders of Code sessions and Code scheduled tasks to the same paths on the new device, or to the same place under the new home folder if its path changed. Then the user opens each folder in the **Code** tab and clicks **Trust workspace**.

Sofia's home folder has a new path, so she places each listed folder at the matching spot under it, opens each in the **Code** tab and clicks **Trust workspace**. She then imports the same file again from **Settings > Import & export**.